**Why checking only the callback misses a conflict**

An app that inspects just its redirect URI will overlook one case in the Claude Platform OAuth linked billing beta. When the conflicting connection is made after the person approves, the refusal comes from the token endpoint during the code exchange. The redirect can also report the error, alongside `state`, but only if the person comes back to the app. No earlier detection is possible, as the pushed authorization request succeeds regardless. In both places the code is `user_profile_already_linked`.